Ten requests per minute is the total that one Claude Enterprise organization can spend on validating plugin marketplaces, whether the checks are of uploaded archives or of public GitHub repositories. Six repository checks in a minute, for example, leave four for archives. Every such request also uses up part of a second allowance, the 300 per minute shared by Plugins API `GET` requests. These two limits govern Validate Plugin Marketplace Archive.